**We're about to build our first eval set for Claude's work. My instinct is to make it as big and exhaustive as possible before we move on. Is that what Anthropic recommends?**

The recommendation is the opposite. "The path to an AI-native SDLC: where and how to start" (December 17, 2026) says to use a small sample as your first eval set (test cases that define correct results for your team) and to keep the step short. It names three places to start: incidents, reverts and fix-forwards; bugs that review missed; and review comments that found real problems. With that sample in hand, you test Claude's work against your own code and your own reviewers.